A concert-ticket aggregator has two lookups that return venue links to its seating-advice agent. One is a custom tool, and the other lives on the company's MCP server. The agent opens links from the first and can't open links from the second, although the addresses look alike.

What matters on self-hosted Claude Managed Agents is where a URL came from. The page-reading tool, `web_fetch`, accepts URLs from four places: user messages, custom tool results, search results and fetched pages. A custom tool result is on that list, and an MCP tool result is not, nor is a system prompt or a file.

For links that come only from the MCP server, the developer can send them in a user message. Alternatively, the lookup can be offered as a custom tool, since URLs in its results can be fetched.